**One validation message with two possible levels**

Pointing a Claude Code marketplace entry at a hooks file by its path, or listing the hooks as an array, uses a form that marketplace entries do not support yet. How seriously `claude plugin validate` takes this depends on the outcome. If its message states that the plugin won't load, the finding is an Error; otherwise it is a Warning. The text says the file-path and array forms are "not yet supported in a marketplace entry", and the field to edit in `marketplace.json` is `plugins[i].hooks`.